**Choosing which folders Claude Desktop can reach**

Any file operation that a user can do by hand, the MCP (Model Context Protocol) Filesystem Server can do too, because it runs under that user's account permissions. For this reason, a Claude Desktop user should expose only folders they are comfortable having Claude read and change. The allowed folders are set in `claude_desktop_config.json`, as the arguments after the package name in `args`, where paths can be edited or added. This example allows one folder:

```json
"args": [
  "-y",
  "@modelcontextprotocol/server-filesystem@2.4.1",
  "/Users/username/Downloads"
]
```